**What a bash tool restart clears**

A restart of a Claude API bash tool session (`bash_20250124`), which Claude requests with the input `{"restart": true}`, produces a clean shell. The working directory from the old session is gone. Environment variables set earlier are gone too, and so are any processes that were running. Commands issued after the restart run in a new bash process that has none of that shell state.